**Skill scanning and marketplace or organization plugins**

Skill scanning in Claude Desktop on third-party (3P) doesn't apply to plugins that come from marketplaces or from the organization plugins directory, and it doesn't apply to the skills inside those plugins. Administrators can stop users from adding their own marketplaces. Plugins that users upload are scanned only in Claude Desktop 20.10192.0 or later; on earlier versions, the app doesn't scan uploaded plugins either.